**Overriding the Zoom Phone Smart Embed iframe URL**

An integration that shows Zoom Phone Smart Embed in an iframe can override the URL that the iframe loads. Doing so is optional. The address to use is a path on `applications.zoom.us`, found in the Zoom Phone Smart Embed docs. In the Zoom plugin for Claude, which is partner-built and kept in anthropics/knowledge-work-plugins, the Zoom Phone reference assigns this override to the variable `ZOOM_PHONE_SMART_EMBED_URL`.

```
# optional iframe URL override
ZOOM_PHONE_SMART_EMBED_URL=
```